Hannah, a systems administrator at a university research lab, has a trace collector that she usually reaches by its numeric address on a custom port, with a login embedded in the link. She wonders whether she can paste that link straight into her Terraform configuration.

She cannot. In the Anthropic Terraform provider, the `endpoint_url` argument of `anthropic_telemetry_destination` is the base URL of the collector's OTLP/HTTP endpoint, and it has strict rules. It must use `https` and a hostname, not an IP address. If a port appears, it must be 443. The URL must not contain a query string, a fragment, or a username and password, and it is limited to 2,048 characters.

Hannah therefore needs a hostname for the collector, served over `https`, in the form of the documented example:

```terraform
endpoint_url = "https://gateway.example.com"
```